**Questions and answers on the Amplitude connector's tools**

*What is the Amplitude connector for?*
It is a connector in the Claude marketplace on claude.com. By connecting AI workflows to Amplitude's platform for behavior analytics and experimentation, it lets users search their Amplitude data, access it and get insights on it.

*Which of its tools start with "manage"?*
There are three: `manage_amp_entities`, `manage_amp_events` and `manage_amp_properties`.

*Which start with "search"?*
Two do: `search_amp_data_taxonomy` and `search_amp_entities`. The word "entities" therefore shows up in both the "manage" group and the "search" group.

*Do any tools stand alone, outside a larger group?*
Yes. `query_amplitude_data`, `render_amplitude_chart` and `run_amp` are each the only tool with their opening verb.

*What does the "get" group contain?*
It holds nine tools: `get_amp_session_replay_info`, `get_amp_taxonomy`, `get_amp_user_data`, `get_amplitude_agent_analytics_info`, `get_amplitude_charts`, `get_amplitude_context`, `get_data_warehouse_destinations`, `get_from_url` and `get_session_replay_timeline`.

*Do some subjects appear under more than one verb?*
Several do. Taxonomy is named in `get_amp_taxonomy` and again in `search_amp_data_taxonomy`. Charts are named in the plural in `get_amplitude_charts` and in the singular in `render_amplitude_chart`. The exact spelling also varies between names: `run_amp` and the "manage" and "search" tools use the abbreviation `amp`, while `query_amplitude_data` and `render_amplitude_chart` write out `amplitude` in full.